An app administrator is asked which permissions a new Zoom integration should request so that it can read evaluations and add interactions. She hopes that one broad permission name covers everything. The Zoom plugin's Quality Management reference, in Anthropic's knowledge-work-plugins repository, advises a closer look. For the Zoom Quality Management API, it notes that scope names, the names of those permissions, are defined per operation and frequently use granular scope names. Its instruction reads: "Check the API Hub operation page for the exact scopes before implementation."

The reference's endpoint tables show methods, paths, summaries, and operation IDs, without scopes. So the administrator looks up each operation that the app will call, such as `GET /qm/evaluation` and `POST /qm/interactions`, on its own Zoom API Hub operation page and notes the exact scopes there before the build begins.